Two places deserve a look when an application calls the Claude API through a framework or client library: the tool's own settings and the request body it sends. Either may show `top_k`, `temperature`, or `top_p` set on the developer's behalf. On Claude Sonnet 4.5, Claude Haiku 4.5, Claude Opus 4.5, Claude Sonnet 4.6, Claude Opus 4.6 and Claude Opus 3 (model access on request), a non-default value for any such sampling parameter might produce unmarked text. Removing whichever ones appear is the step to take for output that must carry Anthropic's text watermark.